**Q: Our product manager doesn't write code but keeps asking what a Claude Managed Agents session cost and which tools it leaned on. I'd also love to point her at one exact moment in the run. Options?**

Send her to the session viewer in the Console. It lets anyone inspect a session of Managed Agents (beta) with no code, and it displays the transcript, per-tool stats, cost and threads. Her two usual questions map to the cost and per-tool stats views.

For the exact moment, use the viewer's deep link to a single event. Add this query string, substituting the ID of the event you want her to see:

```
?event={event_id}
```